A platform engineer at a logistics company keeps the record of her organization's services in Port and does much of her daily work in Claude. She is tired of switching windows and copying catalog details into her conversations by hand, and she wonders whether the two can be linked.

The link she wants is Port IO, a plugin listed in the Claude marketplace at claude.com/marketplace/plugins/port-io. Its listing says that it connects Port's context lake and software catalog directly to Claude, which fits her case because the catalog is where her service records live. The plugin's tagline is "Search your context lake and safely run actions," so it covers both looking things up and acting on them. To get it, she opens the marketplace page and selects "Add to Claude," a link that opens in a new tab.